**Q: I tried to pick up a paused response in the Claude API beta Messages endpoint and got a 400 with `resumption_request_changed`. What did I do wrong?**

One of two things. Either your request differs from the paused request in a field that it must keep, or the blocks you appended are not the complete blocks returned before the pause.

Start with the error message, which names the first field that differs. If a field changed, send the same value that the paused request had. If the appended blocks are the problem, send the complete blocks. The error has HTTP status 400, and its `details` object, `BetaResumptionRequestChangedErrorDetails`, also carries `error_code: "resumption_request_changed"`.